**Q: On Claude Enterprise we leaned on the Compliance API and Analytics API. What's the monitoring story once Claude Desktop runs on our cloud provider, and does it log people's prompts?**

Claude Desktop on 3P (third-party provider) can send OpenTelemetry export to your own collector, which covers many capabilities of the Compliance API and Analytics API. By default it sends metadata only, not prompts.

That metadata includes the user's identity and the paths of connected folders. If you turn on skill scanning, a scan summary can also quote the skill. Prompt and tool content is something you opt in to, and when you do, that content goes only to your collector.